**Why `"allow"` didn't let a tool call through in Claude Code**

A hook script may print a valid `permissionDecision` of `"allow"` and see the tool call refused anyway. The likely cause is that the script ended with exit code 2. For Claude Code's `PreToolUse` event, that code keeps the call blocked whatever the accompanying schema-valid JSON says about allowing it, and adding `continue: false` makes no difference either. The fields are read, yet the blocking error wins. A script that wants its JSON to decide should finish with exit 0.